**Client timeouts, retries and rate-limit headroom**

The timeout and retry settings of a Claude API SDK client are among the levers for bounding the slowest tasks. Check both against the application's latency target. Rate-limit headroom, meaning spare capacity below the rate limits, belongs to the same review. Without it, retries that follow 429 errors can themselves become the latency tail, the slowest share of tasks.